Preventing abuse, reducing accidental overspend and sharing resources fairly across users, all while disturbing typical customer usage as little as possible: these goals explain why the Claude API caps what an organization can use. A figure such as 60 requests per minute therefore marks an upper bound and is not capacity promised to the organization. The same reading holds for all Claude API spend limits and rate limits.